**A direct link for a prompt-writing workshop**

Slides for an internal workshop at a travel-booking company include a screenshot of the instructions that Claude Fable 5 runs with in Anthropic's own chat apps. Nobody remembers where the screenshot came from, and the developer who leads the session would rather give attendees a link to the original.

That text is Claude Fable 5's system prompt for claude.ai and the Claude apps, and it is published in the Claude Platform release notes. The system prompts overview page is at platform.claude.com/docs/en/release-notes/system-prompts/overview, and Claude Fable 5 has its own entry there, marked by the `#claude-fable-5` anchor. Adding the anchor to the address points attendees at that model's entry:

```
https://platform.claude.com/docs/en/release-notes/system-prompts/overview#claude-fable-5
```

The developer can paste this address into the slide in place of the screenshot.